**Q: Our office in Germany runs on DATEV and Personio, and a colleague told me AnythingMCP already has connectors for both, so Claude could work with them. Is that right?**

Your colleague is right. AnythingMCP, a Claude marketplace plugin that turns business APIs into tools Claude can use, lists both among its ready-made connectors for German and European business software. The same group includes weclapp, easybill, Billbee, Xentral, Lexware, Shopware, ScopeVisio, Odoo, Bitrix24 and Deutsche Bahn. AnythingMCP's listing also names SAP among the systems it connects Claude to. Each ready-made connector is added with one click, without you writing a connector.